**Calling Redact a Memory Version with curl on the Claude API**

Redact a Memory Version is called on `api.anthropic.com` with a POST that has no body, so the request sets `Content-Length: 0`. The endpoint is in beta and redacts one entry in a memory's history. `$MEMORY_STORE_ID` and `$MEMORY_VERSION_ID` identify the store and the version, and the API key goes in an `Authorization: Bearer` header.

```bash
curl https://api.anthropic.com/v1/memory_stores/$MEMORY_STORE_ID/memory_versions/$MEMORY_VERSION_ID/redact \
    -X POST \
    -H 'Content-Length: 0' \
    -H 'anthropic-version: 2026-10-21' \
    -H 'anthropic-beta: agent-memory-2026-07-22' \
    -H "Authorization: Bearer $ANTHROPIC_API_KEY"
```